A software engineer at a mid-sized buyout fund gets a request from the deal team. They want Claude to produce quick tables showing how a deal's payoff shifts when the price, debt load or timing changes, and the engineer needs to know whether Anthropic has published anything for that.

The returns-analysis skill covers this. It belongs to the valuation-reviewer agent plugin in Anthropic's GitHub repository anthropics/financial-services, at this path:

```
plugins/agent-plugins/valuation-reviewer/skills/returns-analysis/SKILL.md
```

The skill builds quick sensitivity tables of IRR (internal rate of return) and MOIC (multiple on invested capital) for evaluating private equity deals. It models returns across five kinds of scenario: entry multiple, leverage, exit multiple, growth and hold period. The repository's README says its agents draft analyst work product for review by a qualified professional and do not make investment recommendations.